A "shot-by-Director-of-Photography" feel is what ruins the authenticity of creator-style UGC video, in the view of one skill written for Claude. It blames camera choices made without being asked: a slow push-in on the speaker, a cut to a product close-up on the punchline, a progression from mid-shot to over-shoulder to close-up across segments, and per-segment reference images from the `nano-banana-2` image edit model that each show the same person from another angle. All four are marked as wrong defaults in the QuickDesign CLI skill (`quickdesign`).